**Skill versus the Marketing plugin in Claude**

*I keep seeing "skills" and "the Marketing plugin" mentioned for Claude. Same thing? And how do I use them?*

They're related but different. A skill is a set of steps written down for Claude, suited to work that follows the same steps each time, such as a brand review or a performance report. The Marketing plugin adds a whole set of marketing skills at once. After you add it, you can use those skills in any chat by typing / and the skill's name, for example `/brand-review`. You can also customize the plugin so that its skills follow your team's own process.